**Guided workflows for full-stack apps on Amplify Gen 2**

Authentication, data models, storage, GraphQL APIs, and Lambda functions are the five areas in which one Claude marketplace plugin says it offers guided workflows. The stated purpose of those workflows is building full-stack apps, and the version named for them is AWS Amplify Gen 2. This claim comes from the marketplace listing of the plugin named AWS Amplify.